**A project script ran though nothing was sent**

A mobile developer opened a new Code session in her app's folder, typed half a question, and changed her mind. Later she noticed in a log that the project's hook had fired and that its local tool server had started.

For third-party (3P) deployments, Claude Desktop v19.28495.1 (2026-12-15) changed new Code sessions in a folder on the computer: they can start while the person types. In a trusted folder, the folder's hooks and MCP (Model Context Protocol) servers then run even if nothing is sent.

Her log entry is therefore expected. Pressing send is no longer what sets those pieces off, so she reviews what the hooks and MCP servers in her trusted folders do when they run.